`session.resources[0].file_id` in Claude Managed Agents identifies the file as mounted in the session, and it differs from the ID of the file that was uploaded. Creating the session makes a session-scoped copy of the file, and that copy has its own ID. The TypeScript beta SDK shows the difference:

```ts
const uploaded = await client.beta.files.upload({ file })
const session = await client.beta.sessions.create({
  /* ... */
  resources: [{ type: 'file', file_id: uploaded.id, mount_path: '/data.csv' }],
})
// session.resources[0].file_id !== uploaded.id
```